An application may see this in the `stop_details` of a refusal from the Claude API:

```json
"resumption": { "type": "available_on_other_model", "token": "Er0BCkYIBxgC..." }
```

It can retry within 5 minutes on another allowed model, and if `messages` ends in all the turn's complete blocks, that model takes over the turn. Alternatively, the request may have used server-side fallback with Resumable Messages enabled (beta, header `resumption-2026-10-08`). The handling afterward is shared, so one code path can serve both situations. What they have in common is the set of rules for the `fallback` block, which marks the change of model.